**We reach Claude through AWS, and a sister team goes through Google Cloud. Can either of us mount GitHub repos with Managed Agents, or is it only on the direct API?**

GitHub access in Claude Managed Agents is offered on three platforms, in beta on each:

- Claude API
- Claude Platform on AWS
- Claude Models on Google Cloud (Anthropic managed)

You can use it if your AWS access is through Claude Platform on AWS, and the other team can if theirs is Claude Models on Google Cloud (Anthropic managed). The feature lets a session mount a GitHub repository in its sandbox and connect to the GitHub MCP server to make pull requests. It is in beta on every model and requires the `managed-agents-2026-04-01` beta header.